**How the Office add-in finds a connector's authorization server**

Before it can sign a user in to a connector (a remote MCP server), the Claude add-in for Excel, PowerPoint, Word, or Outlook has to learn which authorization server to use. On a third-party platform such as Amazon Bedrock or an LLM gateway, the MCP server supplies this in either of two forms. It can identify the authorization server in protected-resource metadata, as RFC 9728 describes, or it can publish RFC 8414 authorization-server metadata on its own origin at this path:

```
/.well-known/oauth-authorization-server
```